Growers using an irrigation-planning app stare at a blank screen while Claude works out a watering schedule. The developer built the integration like a form submission: send one request, wait for one reply. She wants to show progress, let growers add remarks such as "the north field flooded", and return readings from her own soil sensors when Claude needs them.

A session in Claude Managed Agents, which is in beta, supports this because traffic flows both ways. A session is one run of a previously created agent, started with `POST /v1/sessions`.

- **Out of the session:** it streams events back to the application, which can use them to update the screen.
- **Into the session:** the application sends user messages, such as the grower's remark, and tool results, such as the sensor readings.

Her app therefore needs a part that reads the stream and a part that sends input.